Halfway through a refactor, Nadia wants to push her Claude Code conversation out of the way and let it continue unattended. She presses `←` as usual, but this time a question titled `Background this session?` stops her, and she doesn't know what she would lose by agreeing.

Pressing `←` backgrounds a session and opens agent view, a research preview feature. The dialog means that the session has in-flight background work that would stop or be interrupted by the move. Causes include a running monitor, a dynamic workflow with subagents still running, and automatic replies to comments on an artifact.

Nadia can run this command in the session to see everything that's running:

```text
/tasks
```

She then has two choices. She can confirm to background anyway, accepting the interruption, or choose `Stay` to let the work finish first.